A platform engineer named Tomás writes a script that supplies environment variables to a local build-status MCP server. On machines that need no extra variables the script prints nothing, and on those machines the server never comes up.

Claude Desktop on 3P treats empty output from `envHelper`, the environment helper script of a `stdio` entry in `managedMcpServers`, as a failure. Whenever that script fails, the local server does not start. A script with nothing to set must print `{}`. The reverse case also needs care: when a value comes back empty, the script should fail on purpose.

```sh
#!/bin/sh
if [ ! -f /etc/build-status/token ]; then
  echo '{}'
  exit 0
fi
token=$(cat /etc/build-status/token)
[ -n "$token" ] || exit 1
printf '{"BUILD_TOKEN":"%s"}\n' "$token"
```

Tomás's machines without a token file now print `{}`, and a blank token file makes the script fail.